Members, requests and sharing in Vani are the subject of several tools in one Claude marketplace plugin. Member tools come in three forms, `createSpaceMembers`, `createTeamMember` and `createEditionMember`. Requests come in pairs, with `createSpaceRequest` matched by `acceptSpaceRequest` and `createTeamRequest` matched by `acceptTeamRequest`. External sharing has `createExternalShare`, and `createSpace` is the tool named for creating a Space, Vani's term for a workspace. All nine appear in the tool list of Vani by Zoho.